**Why would Claude Code be sending my `X-Team` header? I only set that up for the `ant` CLI.**

You probably exported `ANTHROPIC_CUSTOM_HEADERS`, the environment variable that adds your own HTTP headers to `ant` requests. Once it is exported, other programs in the same terminal that read the variable send those headers as well. Claude Code is one of them, and so are programs that use the SDK.

To apply the headers to a single command, set the variable inline rather than exporting it:

```bash
unset ANTHROPIC_CUSTOM_HEADERS
ANTHROPIC_CUSTOM_HEADERS="X-Team: docs" ant models list
```

Each header goes on its own line as `Name: value`. In `ant`, the variable requires the latest version and is ignored on Claude Models on Google Cloud (Anthropic managed).